**I filtered our Claude cost report with `products[]=messages_api` and assumed the total was everything relevant. A teammate says I could be missing spend. Are they right?**

Your teammate has a point. In the Usage and Cost Analytics API, a `products[]` filter retains only the rows attributed to the products you list. Two kinds of data drop out: rows that carry no product, and traffic attributed to a different product, such as `message_batches_api` or `managed_agents_api` in your case. Run the same query against `GET /v1/organizations/analytics/cost` without the filter and compare the two totals. Any gap is what the filter excluded. Make the same comparison when you filter `GET /v1/organizations/analytics/usage`.